A request sent to Claude Fable 5.2 may be declined by a classifier, an outcome called a classifier refusal. An application built on `claude-fable-5-2` can deal with that case by handling the refusal and sending the request again to a different Claude model. Retrying on another model in this way is known as fallback on Claude Platform.